# Annotated Prompt: Three Layers of Memory Instructions for a Gardening Assistant

A gardening assistant built on `claude-opus-5-6` keeps notes between chats through the Claude API memory tool, enabled with `tools=[{"type": "memory_20250818", "name": "memory"}]`. The instructions that Claude receives about memory come from three places, and the developer writes only the last.

## Layer 1: text that the API inserts

The presence of the tool in `tools` causes the API to add this to the system prompt, so sending a copy is unnecessary:

```text
IMPORTANT: ALWAYS VIEW YOUR MEMORY DIRECTORY BEFORE DOING ANYTHING ELSE.
MEMORY PROTOCOL:
1. Use the `view` command of your `memory` tool to check for earlier progress.
2. ... (work on the task) ...
   - As you make progress, record status / progress / thoughts etc in your memory.
ASSUME INTERRUPTION: Your context window might be reset at any moment, so you risk losing any progress that is not recorded in your memory directory.
```

The protocol sets an order: look for earlier progress with `view`, then keep recording during the work. Its last line gives the reason, which is that a context reset can erase whatever was not saved.

## Layer 2: the tool description

This layer already tells Claude to keep the memory directory organized.

## Layer 3: the developer's additions

To keep small talk out of the notes, the developer limits the subject matter:

```text
Only write down information relevant to the user's garden in your memory system.
```

If cluttered files appear despite layer 2, a reinforcement can follow:

```text
Note: when editing your memory folder, always try to keep its content up-to-date, coherent and organized. You can rename or delete files that are no longer relevant. Do not create new files unless necessary.
```